To report the quarter's totals, a nonprofit's grants officer wants a script to read the numbers that a budget workbook shows, not the formula text behind them. She also plans to fix a typo in the same script and save. The first goal is easy and the second carries a trap.

In openpyxl, opening the file with `data_only=True` reads calculated values:

```python
from openpyxl import load_workbook

wb = load_workbook('file.xlsx', data_only=True)
```

The xlsx skill in the excel-demo of the anthropics/claude-agent-sdk-demos repository warns that if a workbook opened with `data_only=True` is saved, its formulas are replaced with values and permanently lost. For the typo, the officer should load the workbook without that flag, as in `load_workbook('existing.xlsx')`, which is the skill's pattern for editing while preserving formulas and formatting, and save from that copy instead.